**Q: I asked Claude to list everything on Claude Academy and saw courses but no individual lessons. Where did they go?**

That is how `list_content`, the Claude Academy connector's listing tool, behaves. It lists everything published on Academy, optionally filtered by kind or product, but lessons appear only when `kind=lesson` is requested or when you reach them through their course. In the listing, each course shows its lesson count, and items with video say how many videos they have. To see lessons, ask Claude to list Academy content of the lesson kind, or ask for a specific course's lesson list. A filtered request such as "List every Academy tutorial for Claude Cowork" also uses `list_content`.